The tone matrix, headed "Tone-by-Context Matrix" in the guideline template of Tribe AI's Brand Voice plugin for Claude Cowork, shows how formality, energy and technical depth adjust by context while voice stays constant. The template's usage notes set a floor on its coverage: it should include at minimum cold outreach, proposals and social media. The template's own table has eight rows, adding contexts such as discovery calls, follow-up email and internal comms.